Following a colleague's installation notes, a developer at a bike-courier dispatch service opens the team's existing connection page in claude.ai and looks for a section the notes mention. It is missing, and the developer suspects a display bug.

The missing section may instead reveal what kind of MCP tunnel this is. A tunnel in claude.ai is a research preview tunnel when its page has any one of three signs: a **Beta** badge, the label **Beta token**, or no **Connect tokens** section. A page with no badge can still be a research preview tunnel if **Connect tokens** is absent.

Anyone who already has such a tunnel should first read the guidance titled "Upgrading from research preview", before moving on to a Claude Enterprise MCP tunnel release such as 3.0.0 of December 15, 2026. The release should then be verified before deployment.